When Claude Code proposes a next prompt that matches what you were about to ask, you can send it without retyping. Either `Right arrow` or `Tab` moves the proposed text into the prompt input, and `Enter` then submits it to Claude. Typing your own text makes the proposal go away instead. These keys are how you accept or dismiss Claude Code's prompt suggestions.